A greeting-card copy generator serves dozens of print shops. To get each shop's total for a sales review, the developer planned to fetch time-sliced data and add it up in a spreadsheet.

The Usage and Cost Analytics API can return the totals directly. Under Linked billing (Claude Platform OAuth, beta), each shop has a user profile in the app's organization. Using an Admin API credential, call the usage endpoint or the cost endpoint with two settings:

- Group by `user_profile_id` and nothing else.
- Omit `time_bucket_width`.

Each user profile then comes back as one row. A shop that was idle throughout the time range has no row at all, so a complete roster means filling those gaps from the app's own customer list. A row with a null `user_profile_id` can also appear; it doesn't belong to a named shop.